**Q: Revoking a Claude API key is basically the same as disabling it, right? I can just re-enable it afterwards?**

No, a revoked key can't be brought back. The Revoke API Key endpoint in the Claude API's beta reference turns a key off for good, and the action can't be undone:

```
POST /v1/organizations/api_keys/{api_key_id}/revoke
```

Disabling is the reversible option. `POST /v1/organizations/api_keys/{api_key_id}/disable` keeps the key off only until you call `POST /v1/organizations/api_keys/{api_key_id}/enable`, which turns a disabled key back on. If there is any chance you will want the key again, disable it. Use revoke when the key should never work again.